# One minute and two minutes: the timings in MCP tunnel certificate work

Two short intervals appear when you manage your own certificates on a Claude Enterprise MCP tunnel, and they belong to different tasks.

## 1 minute, after adding a CA

Requests fail unless the certificate authority (CA) behind the server certificate is active on the tunnel, so the CA goes on first. Once an Owner has added `ca.crt`, confirm that it is the right file. In the directory that holds it, print the SHA-256 fingerprint:

```bash
openssl x509 -in ca.crt -noout -fingerprint -sha256 | cut -d= -f2 | tr -d : | tr A-F a-f
```

Compare the output with the full fingerprint that the Owner copies from the row just added. If they differ, the Owner revokes that row alone and adds the file again, because revoking a CA in use makes requests fail. Then wait 1 minute before deploying, since a new CA can take time to apply.

## 2 minutes, after writing a renewed certificate

You renew ahead of the expiry date or to add a hostname. No job does it for a certificate that you issued, and requests fail on expiry. Issue a new `tls.crt` and `tls.key` that meet the server certificate requirements, check them, and write both to each install. The proxy loads them with no restart, and each install's `mcp-proxy` log shows `TLS certificate reloaded` within 2 minutes. Helm pods in `Init` are the exception: delete them so that they restart, and skip the log check.

If the line is missing, `reload cert failed` with no later reload means that the old certificate is still being served and the files need correcting. With no failure logged, and no `mv` or `install` used on Docker Compose, the proxy didn't see the files, so check that you wrote them to this install.